Priya runs IT for a logistics company whose developers sign in to Claude Code through the company's cloud gateway. A new hire reports that the sign-in screen offers nowhere to type the gateway's address and only tells him to contact his IT administrator.

That message appears when the Claude Code setting `forceLoginGatewayUrl` is missing. The Cloud gateway screen that `/login` shows has no URL field, so the address has to come from settings. Priya deploys the key in `managed-settings.json`:

```json
{
  "forceLoginGatewayUrl": "https://claude-gateway.example.com"
}
```

With the key set, the screen displays the gateway URL and connects when the new hire presses Enter. Nobody on the team has to know or type the address.